**Worked example: a follow-up question about a sales dataset**

A developer uses the Anthropic Python SDK and `claude-opus-5-6` to build a two-turn exchange with Agent Skills in the Claude Messages API. Skills run through the code execution tool inside a container. The first request names Anthropic's Excel Skill, `xlsx`, and gives no container ID, so it creates a container.

```python
client = anthropic.Anthropic()

response1 = client.messages.create(
    model="claude-opus-5-6",
    max_tokens=4096,
    container={
        "skills": [{"type": "anthropic", "skill_id": "xlsx", "version": "latest"}]
    },
    messages=[
        {"role": "user", "content": "Create a sample sales dataset and analyze it"}
    ],
    tools=[{"type": "code_execution_20250825", "name": "code_execution"}],
)
```

`response1` comes back with a `container` object that holds the container's `id` and an `expires_at` timestamp. The developer now asks for total revenue and wants that question handled in the same container.

```python
messages = [
    {"role": "user", "content": "Create a sample sales dataset and analyze it"},
    {
        "role": "assistant",
        "content": "\n".join(
            block.text for block in response1.content if block.type == "text"
        ),
    },
    {"role": "user", "content": "What was the total revenue?"},
]

response2 = client.messages.create(
    model="claude-opus-5-6",
    max_tokens=4096,
    container={
        "id": response1.container.id,
        "skills": [{"type": "anthropic", "skill_id": "xlsx", "version": "latest"}],
    },
    messages=messages,
    tools=[{"type": "code_execution_20250825", "name": "code_execution"}],
)
```

Three details make the second call work. The `id` sits beside the `skills` list in one `container` object. The code execution tool appears in `tools` again. The assistant turn contains only the joined text blocks of the first reply, which suffices because the container ID carries the execution state.